build-a-form is a skill in the Paperform plugin for Claude. It takes a description of a form, builds a new Paperform form from it and refines the result. Publishing happens only after confirmation, and the skill then shares the live link. It is meant for requests such as "make me a form" or "build a survey".